While reading the prompts that his recipe assistant sends to Claude, Tomás notices passages about oven cleaning attached to a question about sourdough. He wants a number for how much of the fetched text is off topic.

That number is Precision, one of the retrieval metrics in the Claude Cookbook's retrieval augmented generation (RAG) guide. It is the proportion of retrieved chunks (passages pulled from the knowledge base) that are actually relevant: |Retrieved ∩ Correct| / |Retrieved|. High precision means an efficient system with few false positives, while low precision means many irrelevant chunks are coming back. If Tomás's search returns three chunks and one is correct, precision is 1/3.

The guide's Python evaluation compares `retrieved_links`, the links of the returned chunks, with the expected links in each test item:

```python
correct_links = set(item["correct_chunks"])
true_positives = len(set(retrieved_links) & correct_links)
precision = true_positives / len(retrieved_links) if retrieved_links else 0
```